**The 5-minute prompt cache when some turns are delayed (Claude Sonnet 5.5)**

The 5-minute prompt cache setting on the Claude API loses its price advantage once enough turns follow a long pause. Anthropic inserted pauses of 6 to 32 minutes before a randomly chosen share of turns in a 20-issue triage job on Claude Sonnet 5.5. With 10% of turns paused, the 5-minute setting cost 54% more than the 1-hour setting. With 5% paused, it cost 5% more on average, a difference that falls within run-to-run variation.